**Worked example: one Claude Code version on a laptop and in CI**

Priya installs Claude Code on a new laptop and also adds it to her team's CI pipeline, where each job runs in a fresh container. She wants a feature that is flag-gated: Claude Code turns it on through feature flags that it fetches from Anthropic.

*On the laptop, session one.* The feature isn't available. This is possible in the first session after an install. During the session, Claude Code fetches its feature flags and saves them on the laptop.

*On the laptop, session two.* Priya closes Claude Code and launches it again. The flags from the earlier session are on the machine, so the feature is now present. Had the first session not fetched the flags, the restart would have had nothing saved to use.

*In CI, run one.* The container starts with no saved flags, which makes this a first session, and the feature can be missing.

*In CI, run two and onward.* Each job gets a new container that doesn't hold the flags any earlier run saved. For Claude Code, run two is again a first session, and so is run fifty. The flag-gated feature can be missing on every one of them.

The difference between the two outcomes is whether a session starts with flags that an earlier session saved. Her laptop carries them from one start to the next, and her CI containers don't. The same applies beyond CI to any environment that starts without the previously saved flags.